**The `action` field of `claude_code_security_scan_project_updated`**

`action` on the Compliance API activity `claude_code_security_scan_project_updated` states which state change was applied to a Claude Code Security scan project, and `scan_project_id` identifies that project. The activity comes from `GET /v1/compliance/activities`. The field has ten possible values:

- `"archived"`
- `"billing_pause_lifted"`
- `"created"`
- `"migrated"`
- `"paused"`
- `"resumed"`
- `"settings_updated"`
- `"unarchived"`
- `"unpaused"`
- `"unspecified"`